**Design note: budgeting in a Console organization with both included and purchased credits**

*Context.* Our Claude Console organization is linked to a Claude Ultra plan, which supplies monthly Claude API credits. We also buy credits and have auto-reload on, the setting that tops up the purchased balance at a chosen threshold. The rules below apply equally to Max and Team plans.

*Spending order.* Included credits are consumed before purchased ones. Auto-reload, however, looks at the purchased balance alone. Once that balance reaches the threshold, a reload happens even though included credits may be left. A large included balance should not be expected to hold off a reload.

*Refresh and expiry.* New credits show up shortly after each plan payment is processed, and annual plans get them monthly. Anything unspent lapses at the end of the billing cycle (monthly for annual plans). Since nothing rolls over, we can't save several months of credits for one large job.

*Project isolation.* Every covered product used in the linked organization draws on one shared balance, so a busy project can use credits that another project was counting on. The control for this is a workspace: the project gets a dedicated one, and we set a spend limit on it.

*Monitoring.* The included amount and its expiry date are listed under **Promotional credits** on the Console Billing page, `platform.claude.com/spending/billing`. We check the date there before scheduling heavy work.